**Q: Topics in the Claude Code service delivery webinar?**

Anthropic lists three for "Claude Code for Service Delivery," its on-demand session with Boris Cherny, Head of Claude Code. The first is how the best delivery teams are using Claude Code to transform outcomes for their clients. Next comes how to deliver full legacy modernizations with Claude Code. The third is comparative: what is different about the way Claude Code approaches long-horizon, complex migrations versus other tools. The intended audience is professional services delivery teams, and the session also includes live demonstrations of modernization workflows.